**Picking sample files for a test run**

Before launch, a QA engineer at a landscaping firm wants to see an upload viewer handle every case where a file's Microsoft classification doesn't come through. She needs to know which samples to upload to a Claude Enterprise chat.

The Compliance API's `purview_sensitivity_labels` field, in beta for Claude Enterprise organizations, reports Microsoft Purview sensitivity labels. Its `type` gives the outcome:

- A site photo exercises `not_applicable`, because Anthropic doesn't read labels from kinds of files such as images.
- A damaged, password-protected or older-format Office file can produce `unreadable`, meaning that Anthropic couldn't read a label.
- A file over 30 MiB produces `not_checked`, meaning that Anthropic didn't read the labels. A read that didn't finish gives the same value.

If her organization doesn't get labels, as with zero data retention, the field is absent or `null` instead.